An on-call engineer can begin an incident by reviewing a draft pull request instead of facing a blank terminal. The draft holds a proposed fix and links to the alert, and Claude produced it by matching the stack trace against recent commits. For this to happen, the monitoring tool sends the alert body in `text` once errors cross a threshold, and the saved prompt directs Claude to investigate the alert delivered in that fire payload. The mechanism is an API-triggered cloud scheduled task in Claude Code, a research preview feature.